# Choosing between PreToolUse and PermissionRequest hooks in Claude Code

Claude Code hooks are user-defined handlers that run automatically at points in a session. Two hook events can decide the fate of a tool call, and both answer through a JSON object named `hookSpecificOutput`. They differ in what they respond to and in how the answer is laid out.

**Pick `PreToolUse` when the rule is about the tool call itself.** This event fires on tool calls inside the agentic loop, except `EndConversation` calls. The hook can allow the call, deny it, or escalate it to the user. It can also change the tool's input before the tool runs, or inject additional context for Claude. The verdict goes in `permissionDecision`, with an explanation in `permissionDecisionReason`. This output refuses a call:

```json
{
  "hookSpecificOutput": {
    "hookEventName": "PreToolUse",
    "permissionDecision": "deny",
    "permissionDecisionReason": "Database writes are not allowed"
  }
}
```

**Pick `PermissionRequest` when you want to answer a permission request in the user's place.** The hook allows or denies the request on the user's behalf. When it allows, it has two further options: modify the tool's input, or apply permission rules so the user isn't prompted again. Here the fields sit one level deeper, in a `decision` object:

```json
{
  "hookSpecificOutput": {
    "hookEventName": "PermissionRequest",
    "decision": {
      "behavior": "allow",
      "updatedInput": {
        "command": "npm run lint"
      }
    }
  }
}
```

That output approves the request and sets the command to `npm run lint`.

| Need | Event |
| :- | :- |
| Hand the decision to the user | `PreToolUse` |
| Give Claude extra context about the call | `PreToolUse` |
| Spare the user a repeat prompt through permission rules | `PermissionRequest`, when allowing |
| Rewrite the tool's input | Either event, in its own layout |